When `ant apply` rejects a CI job's credentials, compare the organization and workspace they resolve to with the ones written in `claude-lock.json`. The Claude CLI accepts only a match with that lockfile, which records where the managed resources live. The pipeline therefore needs an identity with access to exactly that organization and workspace, and it should obtain it without keeping an API key in storage, through Workload Identity Federation.